**I keep seeing names like `commit-commands@claude-plugins-official` in Claude Code. What does that mean, and do I have to set up the marketplace every time I want a plugin?**

You add a marketplace to Claude Code only once. After that, you install plugins from it by name. In your example, `commit-commands` is the plugin and `claude-plugins-official` is the marketplace it comes from.

The path to your session has three steps. First, the marketplace, which is a catalog of plugins, lists the plugin. Next, you install that plugin as a single unit: one directory holding its skills, agents, hooks, MCP servers, and other components. Finally, Claude Code loads those components.